When Olumide reviews a flagged deposit by hand, he searches old tickets for cases that looked alike and checks how they ended. He wants his agent to have that same habit, drawing only on cases that already have a verdict.

The `hybrid_search_similar_frauds` custom tool in the Claude Cookbook's fraud review agent (Claude Managed Agents with MongoDB Atlas, in Python) does this. It takes a required `transaction_id` and an optional `k`, the number of precedents, which defaults to 5. The handler uses the transaction's own stored embedding and text as the query, then runs `$rankFusion`, a stage in MongoDB 8.0+ that merges vector and full-text rankings by reciprocal rank. Results are filtered to `DECIDED_STATUSES`, the statuses of decided cases. One more line stops a case from citing itself:

```python
candidates = [c for c in candidates if str(c.get("transaction_id")) != str(transaction_id)]
```